**Q: I'm new to Gamma. Is it only for slide decks, or has it branched out?**

Gamma began with presentations and then expanded into websites. Anthropic's customer story describes websites as the company's next act: the team had recently released a feature, powered by Claude, that lets people use AI to create and publish a website on their chosen domain, meaning the web address they pick. At the time of that story, Gamma had also recently raised a Series A, an early round of venture funding, led by Accel Partners.